For a classroom demo, a programming instructor named Kwame wants his students to watch Claude's words appear live in the terminal. He turned on streaming output for `claude -p`, but the projector now shows a wall of JSON objects with the words buried inside them.

Claude Code's `stream-json` output prints one JSON event per line, and the command-line JSON tool jq can keep only the text deltas, the events that carry newly generated text:

```bash
claude -p "Write a poem" --output-format stream-json --verbose --include-partial-messages | \
  jq -rj 'select(.type == "stream_event" and .event.delta.type? == "text_delta") | .event.delta.text'
```

The filter selects events of type `stream_event` whose delta type is `text_delta` and prints `.event.delta.text`. The `-r` flag makes jq output raw strings without quotes, and `-j` joins them without newlines, so the tokens run together as continuous text.